Philip Martin, Uber's Chief Information Security Officer, told Anthropic in an interview published October 13, 2026 what he saw as the big difference between prior models and the frontier models of that time. It was their ability to incorporate additional context over long time horizons and, as a result, generate very specific outputs. He said that in security reviews and threat modeling, Uber can let the models consume a service's code, design documents, Jira issues and historical context on what the service is supposed to do and what it interacts with.